**Console domain settings and per-request lists: which one wins?** I've worked with systems where the most specific config takes priority, so I expect my request's list to apply.

Here the two work together, and a request can't widen what the organization permits. Organization-level domain restrictions are configured in the Claude Console. The `allowed_domains` list on a web tool in a Claude API request must be a subset of the organization-level allowed list, and any entry outside it causes a validation error.

Blocked domains follow the same logic. When a request-level allowed list includes a domain that your organization blocks, the API rejects the request with a `400` error that names the conflicting entries.